**Q: I thought Haiku models couldn't think and that you needed Opus for it. Has that changed? What about Sonnet?**

Opus isn't required. Thinking, the Claude Platform feature in which Claude reasons through a problem before it answers, is supported on two Haiku models and four Sonnet models.

The Haiku models are `claude-haiku-5-5` and `claude-haiku-4-5-20251001`. The Sonnet models are `claude-sonnet-5-6`, `claude-sonnet-5-5`, `claude-sonnet-5`, and `claude-sonnet-4-6`. Any of those six supports thinking, which helps most when the answer depends on steps, as in math, coding, analysis, and agent work.